Before a Claude Code hook is deployed in a plugin, it can be exercised against sample input. Hooks execute in response to Claude Code events such as PreToolUse, Stop or SessionStart. The tool for this pre-deployment check is `test-hook.sh`, located at `scripts/test-hook.sh` in the hook-development skill that belongs to the plugin-dev toolkit in Anthropic's claude-plugins-official repository.